Forced degradation of 131 antibodies with clinical-stage variable regions, at both low and high pH (Lu et al., mAbs 2019), together with Sydow et al. (PLoS One 2014), underlies a ranking of sequence motifs by chemical liability. How fast a motif reacts varies with its exposure and local flexibility. With that caveat, the binder-gauntlet skill's thresholds reference names Asp-Gly as the most labile motif for isomerisation and Asn-Gly as by far the most labile for deamidation.